`vimInsertModeRemaps` is a Claude Code interface setting that maps a two-key INSERT-mode sequence, such as `jj`, to Escape. Its scope is narrower than that of many interface keys: it goes only in user settings (`~/.claude/settings.json`) or in the managed settings that an organization deploys. The project file `.claude/settings.json` and the local file `.claude/settings.local.json` are not valid places for it.